**Testing my Claude Managed Agents denylist. The fetch attempt produced a visible failure, but searching for the same site just came back without it. Is search filtering broken?**

Both tools are working as designed. When a domain list (`allowed_domains` or `blocked_domains`) does not allow a site, `web_search` leaves those results out of what it returns. `web_fetch` is asked for one specific URL, and if its list does not allow that URL, the agent gets an error result.

You can confirm the fetch case in the session's events: the `agent.tool_result` event carries `is_error: true`, and its content names the error code `url_not_allowed`. For the search case, test that the excluded site is absent from the results. Each tool is judged against its own list.